Your version-controlled file still says `acme/api`, but that GitHub repository now goes by a new name and a different repository is called `acme/api`. Pushing the file to a Claude Tag Bundle can give Claude access to that other repository. The safeguard is to read the Bundle's repositories again and refresh the stored names before updating through the beta Claude Tag API (Claude Enterprise organizations only), because a renamed repository's former name can grant access to whichever repository took it.